**Q: I'm new to administering Claude Desktop. After copying someone's data to a replacement device, I noticed a file called `ant-did` doesn't match the one on the old computer. Does that matter?**

Yes, it does. In Claude Desktop on third-party (3P), `ant-did` sits in the application-data directory, the folder you copy to the new device together with related folders. After the copy, the file on the new device needs to have the same contents as the one on the old device. When the two differ, start the copy over from step 1. Comparing the two files is one of the standard checks when a user reports missing chats, tasks, Code sessions, or projects after a copy.